**Chunking user uploads of unknown format**

When users upload their own documents to a Retrieval Augmented Generation (RAG) system, nothing may guarantee how those files are formatted. The chunking method, which breaks each document into retrievable pieces, then has to cope with any kind of document. Splitting by number of characters does so, which makes it the most dependable fallback. Claude Academy's "Claude with Amazon Bedrock" course therefore identifies character-based chunking as often the safest choice in this situation.